"It forgets my name after one message," a tester tells Aiko, who is building a language-practice chat app on the Anthropic Messages API. Her code sends only the newest line that the student typed. The cause is that the Messages API is stateless, a point confirmed in the evaluation of the Claude Cookbook guide "Retrieval augmented generation" (July 2, 2024). A request does not carry over what earlier requests said. To hold a multi-turn conversation, Aiko's app must send the full conversation history with every request. That history includes both sides: the previous user messages and the previous assistant messages. For the third turn, she sends the first user message, Claude's first reply, the second user message, Claude's second reply, and then the new user message.